**Q: Glean plugin for Claude: how do I figure out who should review my change?**

The `code-owners` skill handles that. In the Glean plugin for Claude, it identifies who owns, maintains or has expertise in a specific code area. Choosing who to request a code review from is one of the three situations it is meant for. The other two are working out who to talk to about a system and finding out who has been actively working in a codebase. Its scope is a specific code area, so your question should be about the part of the code your change touches.